An IT administrator named Priya read that Claude Code screens out broken tools, so she is puzzled when a colleague forwards `tools.N.custom.input_schema: JSON schema is invalid`.

The screening is real. When Claude Code loads the tools of an MCP server (a server that adds tools), it excludes any whose input schema would fail the Claude API's validation, so requests normally never include one. The error can still occur, for example in these cases:

- Feature flag fetching is on, but the flags haven't arrived. Before v2.1.328, the error could also occur with fetching off.
- The tool's schema declares a JSON Schema dialect other than draft 2020-12 in its `$schema` field.

Priya checks her colleague's Claude Code version, whether the flags arrived, and what the servers' tools put in `$schema`. Removing or disabling the offending server clears the error.